"Only our office can reach Claude now, so the agent can safely have our Claude key, right?" asks a volunteer developer at an animal shelter, whose nightly agent refreshes adoption listings. The answer is no. IP allowlisting (beta, and for Claude Managed Agents limited to the first-party Claude API) covers the requests that your organization sends, not the agents themselves.

A Managed Agents (beta) session in a cloud environment has no address to add, even when a scheduled deployment starts it. What the agent can reach still has to be restricted: set the environment's `networking.type` to `limited` and list only the hosts that the agent needs. The allowlist should not be relied on to contain an agent holding a Claude API key or Claude API access token. Keep both away from the agent, even in a vault.